**Q: I'm putting together course material and want to reuse some of the MCP docs. Everything in the project is Apache 2.0, right?**

Not everything. The Model Context Protocol project splits its licensing by type of material. Documentation is made available under the Creative Commons Attribution 4.0 International license, which you can read at https://creativecommons.org/licenses/by/4.0. Code and specifications use the Apache License, Version 2.0, although Core Maintainers may approve an alternative open license on an exception basis.

Watch the boundary between the two: specifications are excluded from the documentation category. If your course borrows from general MCP documentation, the Creative Commons license applies. If it borrows from the MCP specification or from project code, look to Apache 2.0.